**"Direction" and "indicative": labels for weaker latency results**

"Direction" and "indicative" mark two weaker kinds of Claude API latency result. A direction comes from a slice of the eval (the project's quality test), which is used when the budget can't hold repeated runs on the whole eval; it is not reported as a number. Indicative describes a result from a single run. Alongside these labels, a before-and-after result says how many tasks and how many runs stand behind it.